`jsonSchemaOutputFormat()` is a helper in the Claude TypeScript SDK, imported from `@anthropic-ai/sdk/helpers/json-schema`. It takes a plain JSON schema and produces the value for `output_config.format` in a `client.messages.parse()` call. Zod does not need to be installed. The call uses structured outputs, the Claude API feature that makes a response follow a schema sent with the request, so the API returns a response conforming to that schema.

```typescript
import { jsonSchemaOutputFormat } from "@anthropic-ai/sdk/helpers/json-schema";

const client = new Anthropic();

const response = await client.messages.parse({
  model: "claude-opus-5-6",
  max_tokens: 1024,
  messages: [{ role: "user", content: "Extract the name: John Smith (john@example.com)" }],
  output_config: {
    format: jsonSchemaOutputFormat({
      type: "object",
      properties: { name: { type: "string" } },
      required: ["name"],
      additionalProperties: false
    } as const)
  }
});
```